# Design note: a "show definition" panel for agents and skills (TypeScript Agent SDK)

This panel lists a session's subagents and skills, names where each came from, and previews the defining file. It uses two TypeScript Agent SDK methods, `getContextUsage()` and `readFile()`.

**Listing entries.** The `agents` and `skills.skillFrontmatter` entries of the `getContextUsage()` response carry `pluginId` and `path` on Agent SDK v0.3.304 or later.

```typescript
// q is the Query object that query() returned
const usage = await q.getContextUsage();
for (const a of usage.agents) {
  console.log(a.agentType, a.pluginId, a.path);
}
```

**Origin column.** `pluginId` reads `name@marketplace`. The suffix isn't always a marketplace: a plugin obtained elsewhere has its origin there, for example `inline` when it was loaded through the `plugins` option. An entry with no plugin behind it lacks the field, and the column stays blank.

**File column.** `path` is absolute and refers to the machine where Claude Code runs. Agents passed in the `agents` option and skills built into Claude Code have no defining file and therefore no `path`, so the preview button is hidden for them.

**Preview.** Having a `path` doesn't guarantee that `readFile()` can open it. Its reach is narrower than the Read tool's: regular files within the session's working directories, such as `cwd` and `additionalDirectories`, and a few of Claude Code's own session files, such as tool results. Other paths resolve with `null`, which the panel renders as "preview unavailable". Adding a broad `Read` allow rule wouldn't extend that reach, and `Read` deny and ask rules still block matching paths.

On success, the panel shows `contents` under the heading `absPath`, the resolved absolute path. It adds a notice when `truncated` is set, meaning the file exceeded the `maxBytes` cap and was cut there. `contents` is text unless `encoding: 'base64'` was requested, in which case the response's `encoding` is `'base64'`.